**How much, for what, and when: one cost row on the Claude API**

Each result from the Claude API's beta Get Cost By Dimension endpoint (`GET /v1/organizations/analytics/cost`) answers three questions. The spend figures sit in an object named `cost`. The dimension values that the row stands for, such as model or product, sit in an object named `group`. The period is given by two timestamps, which in the example response are `starting_at` of `2026-09-01T00:00:00Z` and `ending_at` of `2026-10-01T00:00:00Z`. Together these four members form one element of the response's `data` array.